The platform decides how a Go application falls back to another model after a Claude Fable 5.2 refusal. Code running against the Claude API or Claude Models on Google Cloud (Anthropic managed) can use the server-side route, which is the beta `Fallbacks` parameter. Everywhere else that parameter is undocumented, and the route is client-side: the Anthropic Go SDK middleware `betafallback.BetaRefusalFallbackMiddleware`, found in `lib/betafallback`.